# Troubleshooting: the Claude Code PowerShell tool on Windows

The PowerShell tool lets Claude Code run PowerShell commands natively. It is in preview, and several things that look like faults on Windows are expected behavior.

**Symptom: `where.exe` reports `Error: Exit code 1`.** The command ran correctly. It searched and found no match.

**Symptom: `fc.exe` or `diff.exe` reports `Error: Exit code 1`.** The comparison completed, and the code tells you that the two files differ.

**Symptom: `robocopy` ends with a nonzero exit code.** Look at the number. A code from 1 through 7 reports a result, such as files copied, and the command didn't fail. A copy that really failed exits with 8 or higher.

| Command | Exit code | Meaning |
| :- | :- | :- |
| `where.exe` | 1 | No match |
| `fc.exe`, `diff.exe` | 1 | Files differ |
| `robocopy` | 1 through 7 | A result, such as files copied |
| `robocopy` | 8 or higher | The copy failed |

**Symptom: something defined in your PowerShell profile is missing when Claude runs a command.** The tool doesn't load PowerShell profiles. This is a known limitation of the preview.

**Symptom: you want PowerShell commands sandboxed on Windows.** Sandboxing is not supported for the PowerShell tool on Windows, which is the other known preview limitation.

**Question: which encoding does a redirected file get?** On Windows, Claude Code auto-detects `pwsh.exe` for PowerShell 7+ and falls back to `powershell.exe` for PowerShell 5.1. When the tool is running on PowerShell 5.1, both `>` and `>>` write UTF-8 files.